Where did this Secret come from? A developer at a coffee roaster finds one in the namespace where Claude's connector to the roast-schedule service runs. It isn't in Git, and it has the same name as the Argo CD Application.

The setup component of the Claude Enterprise MCP tunnel stack created it. That component stores the stack's certificates in a Secret named after the Application.

On Argo CD, setup isn't tied to the first install. Every full sync runs it, with two exceptions: when `setup.skip` is `true` in the chart values, and when you use your own server certificate.

```yaml
setup:
  skip: true
```

What later syncs need depends on who creates the certificates. With a setup token, they work without the token after one successful run. With your own CA, set `setup.skip: true` after the first sync.